Vm Disk Cleanup, a Claude marketplace plugin whose listing says it prevents and recovers from disk-full errors in Cowork session virtual machines and Claude Code environments, contains a single component. Under the heading "What's included", its marketplace page shows one item, `vm-cleanup`, labeled as a skill. The skill's name is thus shorter than the plugin's own name and its URL slug, `vm-disk-cleanup`.